**Signed in, but to the wrong organization**

Imagine a developer whose company was already granted self-hosted Claude Managed Agents and who is signed in to the Claude Console under a different organization. The fix is to switch to the organization that has access. If none of the developer's organizations has it, a request is needed, because self-hosted Claude Managed Agents isn't available by default. That request goes to the Anthropic account team.